After seeing several models score zero successful attacks, a product manager asks whether the problem of hidden instructions in web pages is now solved. Anthropic's own answer, in its August 26, 2026 announcement of general availability for Claude in Chrome, is that "Prompt injection remains a moving target." Prompt injection refers to malicious instructions concealed in websites, emails or documents to trick an AI agent into acting against its user. Anthropic said its approach defends against current attacks, but that it also needs to keep its safeguards ahead of attackers' evolving methods. To do so, it said that with each model release it continues to invest in more sophisticated automated systems for attack discovery, red-teaming and building stronger classifiers.